An unattended latency search by `/claude-api latency-optimize` takes its shape from whether the Claude API project has an eval, a test of output quality. Given an eval, it runs a measured search trimmed to the budget, and it says plainly that a small budget yields directions with rough sizes only. Given a budget without an eval, it pays to time the changes most likely to matter and adds the cheapest quality check available. Each of those results carries the label "quality not checked" and is reported as a direction, never a win.